A data analyst named Lucía wants to print a detailed failure message beside each paused Claude Managed Agents deployment in her weekly summary. She opens the schema documentation expecting a message or code inside every error type.

She finds none documented. In the Anthropic Terraform provider's `anthropic_beta_deployments` data source, the failed run's error sits under `items.paused_reason.error.error`, and the nested schemas for its error types, such as `agent_archived_error`, `mcp_egress_blocked_error` and `unknown_error`, list no attributes of their own. The documented path ends at the type name:

```
items.paused_reason.error.error.mcp_egress_blocked_error
```

With no documented field beneath it to read, Lucía builds her summary around the name of the error type and pairs it with the deployment's `name` and `id` from `items`. The provider is in public beta.